A beekeeping supplier's morning digest runs on a schedule with an agent, an environment and shared notes. Its developer tracks their IDs in a spreadsheet and updates version numbers by hand after every prompt change.

With `ant apply`, the `ant` CLI command that manages Claude API resources from files, relative paths replace that spreadsheet. The frontmatter of `deployments/digest.md` can include:

```yaml
agent: ../agents/digest.md
environment_id: ../environments/cloud.yaml
resources:
  - path: ../memory_stores/notes.yaml
    access: read_write
```

The command fills in the real IDs. A path also works inside an object, as in the `resources` entry, where other keys such as `access` are kept. Agent and skill references are pinned to the version just applied, so after an edit to `agents/digest.md` or to a skill, one run also updates everything that references it. For an agent these files don't manage, the developer writes its `agent_...` ID in place of a path.